**The Brand voice plugin by Tribe AI**

Brand voice is a plugin for Anthropic's Cowork that was built by Tribe AI. It analyzes a company's existing documents, marketing materials, and conversations, and distills the brand's voice from them into clear, enforceable guidelines. Anthropic listed it among the pre-built plugin templates added to Cowork on February 24, 2026.